**Counting new sessions from the hook**

To report how many new coding sessions each week brings, an engineering operations analyst named Farah increments a counter whenever her team's `spawn-runner` hook sees one particular cause. The hook is the script that the orchestrator runs for each spawn request in a Claude Code self-hosted environment (public beta on Team and Enterprise plans).

She keys on `CLAUDE_RUNNER_SPAWN_REASON` being `session_created` (the variable needs Claude Code v2.1.318 or later on the orchestrator). That value does mark the first spawn request for a new session, and it calls for no troubleshooting. It isn't a dependable first-request detector, though. If a fixed-fleet or standby runner held the session beforehand, the first request the hook sees can carry `runner_lost` instead, and Farah's counter would miss that session. She can log `CLAUDE_RUNNER_SESSION_UUID` with every request rather than trusting this one value.